A freelance photographer's shoot has run late, the last train has gone, and he needs a bed for the night without spending much. He has no hotel in mind, only a price ceiling and a date, which is today.

The ALL Accor plugin for Claude, which searches and books Accor hotels, accepts requests phrased in everyday language. Its Claude marketplace listing says users can "Ask anything" and gives two sample requests: "budget stay tonight under €150" and "romantic spa hotel in Paris". The first matches the photographer's problem, since it combines a time and a price limit. The second combines a mood, an amenity and a city. According to the listing, users can also compare options, explore the surroundings, and book on ALL.com, which is where the photographer would reserve the room.